**Available Versus Connected: Integration Checks in the employment-legal Plugin**

The employment-legal plugin in Anthropic's claude-for-legal GitHub repository can draw on three kinds of outside systems: an HRIS, or human resources information system (Workday, BambooHR, Rippling, ADP), document storage (Google Drive, SharePoint, Box), and Slack. All of them are optional. Core features run on file access alone, and a feature whose connector is missing falls back to a manual route instead of failing silently. Leave tracking, for instance, uses a local register when there is no HRIS.

The plugin's setup skill, cold-start-interview, therefore has to tell the user accurately what is working. It separates two words. A connector listed in `.mcp.json` is *available*. A connector that is actually responding is *connected*. The skill warns that confusing the two "destroys trust," so it instructs Claude to call a simple MCP (Model Context Protocol) tool, such as a list or a search, and to report ✓ only on a successful response. Configuration alone never earns a ✓.

Each integration is reported in one of three states:

- **✓** means connected (tested).
- **⚪** means configured but not verified. It applies when there is no way to probe the connector, and it comes with a one-line how-to for confirming in MCP settings.
- **✗** means not found, and the report names the manual fallback and how to connect.

Box is the skill's example of connection help. In Claude Cowork the path is Settings → Connectors → Add → Box → sign in. In Claude Code the user adds the Box MCP to their config or uses `/mcp`. Until then the user pastes documents, and connecting Box makes document pulls automatic. After setting up a connector later, the user runs:

```
/employment-legal:cold-start-interview --check-integrations
```